More recent knowledge at a lower price is what the newer Sonnet offers over Claude Sonnet 4.6. The reliable knowledge cutoff moves from August 2025 to October 2026, input falls from $3 to $2 per million tokens, and output falls from $15 to $10. Adaptive thinking is always on, and the effort parameter defaults to `medium` on the Claude API instead of `high`. Context (1M tokens) and max output (128K tokens) stay the same. The newer model is Claude Sonnet 5.6.